A storm cut power to a vineyard's office, and the server that lets Claude read the harvest-log tool has just booted again. The winemaker's nephew, who maintains it, logs in and is about to bring the stack up.

One step comes first. In a Docker Compose deployment of an MCP tunnel (research preview on Claude Platform), the compose file reads `TUNNEL_TOKEN`, the tunnel's token, from the host environment and gives it no default. The export has to be repeated after a reboot and in every fresh shell.

If the tunnel was installed with programmatic access, the token is on disk, so from `mcp-tunnel/` he runs:

```bash
export TUNNEL_TOKEN=$(sudo cat data/tunnel-token)
docker compose up -d
```

For a manually provisioned tunnel, the first line becomes `export TUNNEL_TOKEN='eyJ...'`, using the token copied from the tunnel detail page in the Claude Console.